# Worked Example: A Deploy-Pipeline Rule with `anthropic_federation_rule`

In the Anthropic Terraform provider (public beta), `anthropic_federation_rule` binds an external OIDC identity to Anthropic and mints OAuth access tokens for it. The resource's example usage defines a rule for a deploy pipeline, with placeholder IDs:

```terraform
resource "anthropic_federation_rule" "example_federation_rule" {
  issuer_id = "fdis_01SDCCSbTxrXDpWc1phhtcfK"
  match = {
    claims = {
      event_name          = "push"
      ref                 = "refs/heads/main"
      repository_id       = "123456789"
      repository_owner_id = "987654321"
    }
  }
  name        = "prod-deploy-pipeline"
  oauth_scope = "workspace:developer"
  target = {
    service_account = { service_account_id = "svac_01SDCCSbTxrXDpWc1phhtcfK" }
  }
  workspace_id = "wrkspc_01AbCdEfGhJkLmNpQrStUvWx"
}
```

**The match.** Four claims of the verified JWT are pinned: the event `push`, the ref `refs/heads/main`, the repository ID and the repository owner ID. This satisfies the requirement that `match` include `claims`, `condition` or a `subject_prefix` that is more than a bare wildcard like `*`. Replacing the map with only an `audience` would fall short, as would a `claims` map whose sole entry is an `iss` equal to the issuer's `issuer_url`.

**The name.** `prod-deploy-pipeline` is a valid slug, since names use lowercase letters, digits and hyphens. No other rule in the organization may share it, and a duplicate returns 409.

**The scope.** `oauth_scope` accepts a space-separated list of OAuth scopes. The value `workspace:developer` is one of two that an OAuth caller may set, the other being `workspace:inference`. Any other scope, `org:admin` for instance, requires a Console session.

**The outcome.** A JWT that satisfies these conditions is exchanged for a token that acts as the named service account in the one workspace given by `workspace_id`.